# Decision guide: rerun, import, or rename after a failed EFS bucket setup

Customer-owned storage for Enterprise Frontier Safeguards (EFS, in beta) keeps Sealed Safety Data in an Amazon S3 bucket in your AWS account. You create the resources with Terraform or CloudFormation, using commands from the Claude Console's **Connect storage** dialog, and the bucket is connected there as a storage destination. When a step fails, the question is whether to retry or to start with a new name.

| Situation | Action | Keep the bucket name? |
| --- | --- | --- |
| First Terraform apply fails partway | Run the same apply again, which creates what's missing | Yes |
| Terraform finds the bucket in your own AWS account from an earlier apply | Restore the folder's state, or run `terraform import` | Yes |
| Terraform fails because another AWS account has the name | Delete the storage destination and connect a new one | No |
| CloudFormation fails because the name is taken | Delete the failed stack and the storage destination, then connect a new one | No |
| **Test setup** says Anthropic couldn't run the test | Try the test again in a few minutes | Yes |

With Terraform, who owns the existing bucket decides the path. When a different AWS account holds the name, Terraform has created nothing, and repeating the apply gets you nowhere. After you connect the replacement destination, apply with the commands that the dialog shows for that new destination.

CloudFormation has one additional cleanup item in the name-taken case, which is the failed stack itself.

For the last row, a retry has a limit. If **Test setup** continues to report that Anthropic couldn't run the test, let your Anthropic account team know.